**I've already used all five grouping dimensions on Claude's cost analytics, and I still need a breakdown by kind of token. Do I have to drop one?**

You can keep all five. On `GET /v1/organizations/analytics/cost`, part of the beta Usage and Cost Analytics API, the `cost_type` and `token_type` splits are exempt from the cap of five `group_by[]` dimensions, so you can add either or both.

Expect longer pages afterwards. Splitting this way produces extra rows, and those rows don't count toward `limit`, so a page can hold more rows than the number you requested.

One caution for anyone migrating: the `description` grouping that the legacy `GET /v1/organizations/cost_report` offered is gone from this endpoint, so don't carry it over into the new request.